Getting back an ordinary, unmodified member record is what success looks like when a Claude Enterprise member is signed out through the Admin API. The status is 200, and the body carries `type`, `id`, `email`, `name`, `role` and `added_at` with their existing values. To target the right person, the caller first takes the member's `id`, such as `user_01AbCdEfGhIjKlMnOpQrSt`, from `GET /v1/organizations/users`. That ID then fills the path of the beta endpoint `POST /v1/organizations/users/{user_id}/sign_out`.